Diffchecker is a plugin listed in the Claude plugin marketplace at claude.com. It was made by Diffchecker, and its listing carries the "Anthropic verified" label. According to that listing, the plugin compares text, images and spreadsheets, and it can also redline Word and PDF documents, meaning that it marks up the changes between versions. This work happens on the user's computer with Diffchecker Desktop.